An esports tournament organizer wants only its bracket-preview writer to call Claude. While setting up access from a self-managed Kubernetes cluster, the developer could not recall the pod's exact identity string and typed `system:serviceaccount:*`. It worked at once.

It also works for everything else. In Workload Identity Federation (WIF), a federation rule's `subject_prefix` is matched against the `sub` claim of a pod's service account token. The value `system:serviceaccount:*` matches every service account in the cluster, so any pod, from the stream overlay to the scoreboard, can obtain a federated Anthropic token. The safe value is the full `system:serviceaccount:<namespace>:<name>` with no trailing `*`, which pins both the namespace and the service-account name:

```json
"match": {
  "subject_prefix": "system:serviceaccount:tournaments:preview-writer",
  "audience": "https://api.anthropic.com"
}
```

A trailing `*` is what turns the value into a prefix match.